**What to put in a prompt for polished slides**

Spelling out the qualities of the finished piece gives the best results: a professional tone, thoughtful design, visual hierarchy, and animation where it fits. The sample wording, with `[topic]` replaced by the subject, is:

```text
Create a professional presentation on [topic]. Include thoughtful design elements,
visual hierarchy, and engaging animations where appropriate.
```

Current Claude models such as Claude 4.6 and later models and Claude Haiku 4.5 follow such instructions well, and for presentations, animations and visual documents they usually return something usable on the first try. The capability is known as document creation.